**`AnthropicSseException`, `AnthropicServiceException`, `AnthropicIOException`: what separates these in Claude's C# SDK?**

They differ in where the failure happened. All three are in `Anthropic.Exceptions`.

`AnthropicSseException` is for an error event that arrives inside a stream. SSE stands for server-sent events, the mechanism behind streamed responses.

`AnthropicServiceException` is wider. It catches those stream error events and also every error response, so one block can serve streaming and non-streaming calls alike.

`AnthropicIOException` is thrown when the connection fails before any response arrives. It isn't the class for a connection that drops in mid-stream; that case throws .NET's own `IOException` from `System.IO`.

If you catch both of the first two, put `AnthropicSseException` above `AnthropicServiceException`, because the narrower class has to come first.